For the third command below to find its file, the shell has to still be in `/tmp` (Python):

```python
commands = [
    "cd /tmp",
    "echo 'Hello' > test.txt",
    "cat test.txt",  # The session is still in /tmp
]
```

That continuity comes from the developer's application, which must maintain the same shell session from one turn to the next. The reason is that session state for the bash tool in the Claude API is client-side.